**Q: If my boss only reads the top of a `/competitive-brief` report, she'll still get the main opportunity and the main risk, right?**

Yes. A brief from the competitive-brief skill, part of the Marketing plugin in Anthropic's knowledge-work-plugins repository, is structured to open with an executive summary. That summary has two elements. The first is a 2-3 sentence overview of the competitive landscape. The second is a key takeaway that names your biggest opportunity and your biggest threat. The competitor profiles come directly after it, and fuller sections on opportunities, threats and recommended actions appear later in the brief.